Lena, a backend developer, keeps a text file of prompts that finally worked on her project, and she pastes them into Claude Code each morning along with a reminder about naming rules. Once a Claude Code prompt works for a project, the next step is to make it repeatable, and there are two parts to that.

First, she saves the prompt as a skill, which lets anyone on her team run it as a `/command`. Second, she records the conventions Claude learned in CLAUDE.md, a file that gives every session that context from the start, so Claude doesn't have to relearn it. At the end of a session she can ask Claude Code for help with the second part:

```text
summarize what we did this session and suggest what to add to CLAUDE.md
```